Marek Paris, co-founder and CPTO of Duvo, described an opening he sees in retail and CPG (consumer packaged goods). "There are dozens of high-value operational processes in this industry that have never had a proper system of action," he said in Anthropic's case study on the company. Duvo builds Claude-based AI agents for procurement, supply chain and category management, and it calls processes that are worth millions but that nobody has the hours to run "abandoned work."